**`npm run prep` in the MCP charter workflow**

`npm run prep` is the command an author runs in the `modelcontextprotocol/modelcontextprotocol` repository when submitting a charter for a Model Context Protocol (MCP) working group or interest group.

```
npm run prep
```

It comes after the charter template has been copied into the charter file and its placeholders have been replaced. Once the command has run, the author pushes the changes and then opens the pull request that adds the charter.